**Dates and speed in Databricks SQL**

Anthropic's knowledge-work-plugins repository on GitHub contains a data plugin, and one of that plugin's skills is `sql-queries`. The skill holds references for several SQL dialects. Its Databricks SQL reference covers date and time functions, Delta Lake features and performance tips. A part titled "Common SQL Patterns" follows, treating window functions, CTEs (common table expressions) for readability, cohort retention, funnel analysis and deduplication.

For the present date and time, the Databricks reference gives `CURRENT_DATE()` and `CURRENT_TIMESTAMP()`. Three functions handle date arithmetic:

```sql
DATE_ADD(date_column, 7)
DATEDIFF(end_date, start_date)
ADD_MONTHS(date_column, 1)
```

Argument order matters in `DATEDIFF`. The Databricks form puts the end date first and has no unit argument, while the skill's Snowflake and Redshift references write `DATEDIFF(day, start_date, end_date)`.

Truncation cuts a date down to a period such as a month, and the skill lists two ways to do it in Databricks. Extraction pulls out a single part of a date, such as its year.

```sql
-- Truncate to period
DATE_TRUNC('MONTH', created_at)
TRUNC(date_column, 'MM')

-- Extract parts
YEAR(created_at), MONTH(created_at)
DAYOFWEEK(created_at)
```

The two truncation functions take their arguments in opposite orders: `DATE_TRUNC` names the period first, and `TRUNC` names the column first.

Dates return in the performance advice, where one of four tips is to partition by low-cardinality date columns, meaning date columns with few distinct values. The other three tips are to use Delta Lake's `OPTIMIZE` and `ZORDER` for query performance, to leverage the Photon engine for compute-intensive queries, and to use `CACHE TABLE` for frequently accessed datasets.